**Writing the merged prompt in the single-agent-loop-kit**

The merge step of Anthropic's single-agent-loop-kit has Claude read both subagents' prompts and tool lists side by side and then write one prompt. That prompt keeps the procedure and domain knowledge from both. It drops the instructions the agents had about each other, such as "you need a tracking id, ask the router to call orders first", since one agent now does both jobs. Where the two prompts contradict each other, Claude does not pick a side silently; the conflict is listed in `PLAN.md` for the owners.